**Administrators: no automatic Remote Control on managed computers**

An administrator who wants Claude Code sessions in Claude Desktop not to connect to users' other devices at startup can enforce that per computer, provided it runs Claude Desktop v4.4212.0 or later. The value belongs in the computer's highest-ranked MDM policy or managed settings file, and a user-level `HKCU` registry value is the wrong place for it. A `true` value in server-managed settings doesn't override it. Only automatic connection is blocked, so use the admin console to keep people from turning Remote Control on by hand. The key is `remoteControlAtStartup`:

```json
{
  "remoteControlAtStartup": false
}
```